**Link or file: how Claude Code reads your request**

Tell Claude Code "make a shared task spreadsheet" and you get back a link: Claude chooses the matching claude.ai artifact template and fills it using your words plus material already in the session. Mention a file format like `.csv` and you get a file rather than a template artifact. You can also ask for a template by name. Templates need a session with artifacts available (Pro, Max, Ultra, Team, or Enterprise), and Team and Enterprise organizations must have the template enabled.